The `?? []` in `text.Citations ?? []` substitutes an empty collection when a text block has no citations. It matters in the Claude API C# SDK because `TextBlock.Citations` is null for a block that cites nothing. The full printing loop walks `response.Content`, skips any block that is not text through `TryPickText`, writes the text, and then goes through that block's citations.

```csharp
foreach (var block in response.Content)
{
    if (!block.TryPickText(out var text)) continue;
    Console.WriteLine(text.Text);

    foreach (var citation in text.Citations ?? [])
    {
        if (citation.Value is CitationCharLocation c)
            Console.WriteLine(c.CitedText);
    }
}
```